`helm show values` is the way to read every value that the Claude Enterprise MCP tunnel Helm chart has. Run it with the chart address that is used for installing the chart. When you then set values in `values.yaml`, write each key once. Helm handles a repeated key by keeping its last block only, and it prints no warning about the blocks that it drops.